# How to Check Content Against a "We Are / We Are Not" Table

This procedure comes from `voice-constant-tone-flexes.md`, a reference file in the brand-voice-enforcement skill of Brand Voice, Tribe AI's plugin for Claude Cowork in the anthropics/knowledge-work-plugins repository. The file's central idea is that a brand's voice stays constant while its tone flexes by context, and the check below covers voice.

## Start with the right table

The skill treats the "We Are / We Are Not" table as the anchor of brand voice. Each row pairs a trait the brand has with a boundary it should never cross, and together the rows define the brand's personality.

The file prints a sample with five pairs: Confident versus Arrogant, Approachable versus Casual or sloppy, Direct versus Blunt or aggressive, Data-driven versus Dry or academic, and Innovative versus Hype-driven. That sample is illustrative only. During enforcement, the skill tells Claude to work from the table in the user's own brand guidelines.

## Run the four steps

For every piece of content, the skill instructs Claude to do the following:

1. Check each "We Are" attribute and ask whether the content reflects it.
2. Check each "We Are Not" boundary and ask whether the content avoids crossing it.
3. If a boundary is crossed, revise the specific passage.
4. If an attribute is missing, find a natural place to express it.

## Prioritize

A piece of content does not have to show every attribute. The skill says to put first the 2-3 attributes that are most relevant to the content type and the audience.